The `agent/` directory of the Claude Agent SDK Excel Demo, Anthropic's local-development spreadsheet sample, holds Python scripts that demonstrate spreadsheet generation. They need Python 3.9+ and an environment of their own. Setup changes into the folder, creates a virtual environment named `.venv`, activates it, and installs the packages listed in `requirements.txt`. On Windows the activation command is `.venv\Scripts\activate` in place of the third line.

```bash
cd agent
python -m venv .venv
source .venv/bin/activate
pip install -r requirements.txt
```